Porting a Messages API application to Claude Managed Agents calls for a review of its tool list. The options on the Managed Agents side are its own built-in agent toolset, MCP toolsets and custom tools. Two Anthropic-defined entries don't carry over at present as agent tools, because they belong to the Messages API: the client toolsets `browser_toolset_20260801` for browser use and `computer_toolset_20260801` for computer use.